**Q: My script reads member costs and then updates caps in Claude Enterprise. I assume that means two separate admin keys, one per API?**

One key is enough. A single Enterprise Admin API key can serve both the Usage and Cost Analytics API and the Spend Limits API, provided it holds the scopes of every API the script calls:

- `read:analytics` for the cost endpoint of the Usage and Cost Analytics API
- `read:spend_limits` for the Spend Limits API's `GET` endpoints
- `write:spend_limits` for its `POST` and `DELETE` endpoints

Your organization's primary owner creates the key in claude.ai and picks the scopes at that point, so ask for all three when you request it. The spend limit scopes alone don't cover the cost endpoint.